Ruby programs that write Claude API messages as hashes can leave them alone when upgrading to SDK v2 and API version `2026-10-21`:

```ruby
messages = [{role: :user, content: "Hello, Claude"}]
```

The typed form is what changed. User, assistant and system messages each have a class, named `Anthropic::UserMessageParam`, `Anthropic::AssistantMessageParam`, and `Anthropic::SystemMessageParam`. The union of those three is `Anthropic::MessageParam`, and on the beta side three classes likewise form `Anthropic::Beta::BetaMessageParam`.